# How to change an environment's description with curl

This procedure uses the Claude API directly, through the beta Update Environment method (`POST /v1/environments/{environment_id}`), to give an existing environment a new description.

**1. Set two shell variables.** Put the environment's ID string in `ENVIRONMENT_ID` and your API key in `ANTHROPIC_API_KEY`.

**2. Send the request** with the version and beta headers shown here:

```bash
curl https://api.anthropic.com/v1/environments/$ENVIRONMENT_ID \
    -H 'Content-Type: application/json' \
    -H 'anthropic-version: 2026-10-21' \
    -H 'anthropic-beta: managed-agents-2026-04-01' \
    -H "Authorization: Bearer $ANTHROPIC_API_KEY" \
    -d '{
          "description": "Python environment with data-analysis packages."
        }'
```

**3. Choose the description value deliberately.** The text can have a length of up to 1024. Leaving `description` out of the body keeps the current text. Sending `null` clears it to null, and sending `""` stores an empty string, which is a different result from null.

**4. Read the 200 response.** It contains the environment, including the new description and the `config` object. For a sample cloud environment named `python-data-analysis`, that object looks like this:

```json
{
  "networking": {
    "allow_mcp_servers": false,
    "allow_package_managers": true,
    "allowed_hosts": ["api.example.com"],
    "type": "limited"
  },
  "packages": {
    "apt": [], "cargo": [], "gem": [], "go": [], "npm": [],
    "pip": ["pandas", "numpy"],
    "type": "packages"
  },
  "type": "cloud"
}
```

Three different `type` fields appear there. The outer one, `"cloud"`, marks the kind of environment. The `networking` object has type `"limited"`, and the `packages` object has type `"packages"` and holds one list each for `apt`, `cargo`, `gem`, `go`, `npm` and `pip`.